**Custom tool definition for the Claude API**

A custom tool for the Claude API is a dict with three keys. `name` identifies the tool, `description` says what it does, and `input_schema` is a JSON Schema describing the arguments it accepts, including which ones are required. This Python example defines a tool that reads a document and requires a string `path`:

```python
{
    "name": "read_file",
    "description": "Read the full content of a document by path.",
    "input_schema": {
        "type": "object",
        "properties": {"path": {"type": "string"}},
        "required": ["path"],
    },
}
```